**Kickoff Memo: Agreeing on Goals Before Building a Claude Support Chatbot**

To: engineering and support leads

No chatbot code gets written until both groups have settled the success criteria together. The deliverable is a set of detailed evaluations with measurable benchmarks and goals, in two groups: task performance (how well Claude carries out each task we define) and business impact. This first meeting covers business impact and the starting model.

| Metric | Definition | Starting target |
|---|---|---|
| Deflection rate | Share of inquiries the chatbot handles successfully with no human involved | Typically 70–80 percent |
| Sentiment maintenance | Customer sentiment at the end of a conversation compared with the beginning, measured by sentiment analysis tools | Maintained or improved in 90 percent of interactions |
| Customer satisfaction score (CSAT) | Satisfaction with the chat, usually from post-interaction surveys | 4 out of 5 or higher |
| Average handle time (AHT) | Average time to resolve an inquiry | Generally lower than human agents |

Support leads, please bring two things. The first is a description of how complex our inquiries are, because both the deflection target and AHT depend on complexity, and AHT varies widely with it. The second is the current handle time for human agents, since the AHT goal is a comparison with that figure.

Engineering proposes Claude Opus 5.6 for the first build. Picking a model for support means trading off cost, accuracy and response time, and Claude Opus 5.6 is the recommended starting point for balancing the three. It suits even the most complex support scenarios, those that call for deep reasoning across long, multistep conversations.